**Many tools, few of them used per task**

Picture a Claude API assistant equipped with a large set of tools and instructions, of which a typical task needs only a handful. Everything placed in the model's context is input, and uncached input delays the first token. Definitions can instead be kept out of context until Claude loads the relevant ones; the feature for this is tool search. For instructions, the counterpart is skills. The model may spend turns fetching deferred content, so test the change on an eval.